**Following agent-to-agent traffic in a session**

When one agent messages another inside a Managed Agents session, the beta Claude API records the exchange on both ends. The sending side's output stream gets `BetaManagedAgentsAgentThreadMessageSentEvent`, which exists for observability. The receiving thread's input stream gets `BetaManagedAgentsAgentThreadMessageReceivedEvent` once the message arrives. New child threads are visible as well: so that clients watching the session notice them, the parent thread's output stream receives `BetaManagedAgentsSessionThreadCreatedEvent` each time a child is created.